Every week Kwame, an operations coordinator, fields the same questions: should this channel be public, can this colleague see that doc, may the team's AI agent read this thread? He wants a way to stop deciding item by item.

Anthropic describes its own approach in "Building effective human-agent teams" (June 24, 2026). Rather than granting agent access one doc or Slack channel at a time, Anthropic uses clearly defined security boundaries that apply to entire Slack workspaces, as well as to meeting transcripts and doc libraries. Inside a boundary, context flows to every teammate, human or AI. Anthropic says this increases what humans and agents can access and reduces confusion about what can be shared with whom, since both find the soft boundaries of per-item sharing hard to navigate. A small number of clear, workspace-level boundaries, it says, removes decision fatigue from day-to-day work.